Get Connector is an endpoint of the Claude API, called as `GET /v1/organizations/connectors/{connector_id}`. It retrieves one of the organization's Connectors, meaning a remote MCP server the organization has added, identified by the ID in the path. The endpoint belongs to the Connectors API, which is in beta and open to Claude Enterprise organizations only. Claude Platform (Claude Console) organizations and organizations with HIPAA readiness enabled cannot use it. Each call must carry the header `anthropic-beta: ce-connectors-2026-09-16`.